**Q: I'm new to the Anthropic Python SDK. What's the smallest setup that makes a refused Claude Opus 5.5 request go to another model?**

Use client-side fallback, a beta middleware for the Messages API. Import `BetaRefusalFallbackMiddleware`, give it a list of fallback models, and pass it in the client's `middleware` argument:

```python
from anthropic import Anthropic, BetaRefusalFallbackMiddleware

client = Anthropic(
    middleware=[
        BetaRefusalFallbackMiddleware([{"model": "claude-opus-4-8"}]),
    ],
)

response = client.beta.messages.create(
    model="claude-opus-5-5",
    max_tokens=1024,
    messages=[{"role": "user", "content": "How do I prevent buffer overflows in C?"}],
)
print("Served by", response.model)
```

The call is an ordinary beta Messages request to `claude-opus-5-5`. Should that model refuse, the middleware resends the request to `claude-opus-4-8`, and `response.model` tells you which one served it.